# Annotated Session: Building a Settings Page in Claude Code

This walkthrough follows a developer's prompts in order, with a note on each.

**Opening request**

```text
add a settings page that follows the same layout as the profile page
```

The profile page serves as the reference. Pointing Claude Code at an existing file, test, or pattern makes the new code consistent with the rest of the project.

**Database work**

```text
write the migration, run it against the dev database, and confirm the schema matches
```

The words "run" and "confirm" give Claude Code a means of checking its own work. Asking it to run, test, compare, or verify within the same prompt leads it to iterate, where it might otherwise stop after one attempt.

**First correction**

```text
that is not right: the function signature needs to stay backward-compatible. try a different approach
```

The developer names the constraint along with the objection.

**Second correction**

```text
that is too much. keep only the changes to the validation logic in src/forms/ and undo your other edits
```

This prompt narrows scope by stating which edits remain.

**A recurring slip**

```text
you keep using default exports when this project uses named exports. add a rule to CLAUDE.md so this stops happening
```

CLAUDE.md holds conventions that every session starts with, so this correction becomes a standing rule.

**Final check**

With the page finished, the developer runs `/verify`. That Claude Code command checks the completed change against the running app.

**Closing prompt**

```text
summarize what we did this session and suggest what to add to CLAUDE.md
```

The reply gives the developer candidates for what to remember next time.